`users.list`, under `client.organization` in the Python SDK, returns the members of an organization through the Claude Admin API. Every user in the result carries an `id` (such as `user_01WxYzAbCdEfGhJkMnPqRsTu`), an `email` and a `role`. In a Claude Console organization, the role is one of `user`, `claude_code_user`, `developer`, `billing` or `admin`. The `limit` argument sets the page size, and the loop fetches further pages on its own.

```python
client = anthropic.Anthropic()

users = client.organization.users.list(limit=10)

for user in users:
    print(f"{user.id}: {user.email} ({user.role})")
```